Once a project tag key is archived, the Claude API's beta allows only two things for a project's value under that key: removing the value or sending the same value back unchanged. Adding values to the archived key is not possible. The HTTP 400 error that signals this condition is `tag_key_archived`, and its `details` object is `BetaTagKeyArchivedErrorDetails`.

```
error_code: "tag_key_archived"
```